**Web search request returning code output with `encrypted_stdout`**

*After moving to `web_search_20260318` on the Claude API, my logs show `code_execution_tool_result` blocks, and some have no `stdout` field. Surely web search shouldn't produce code results at all?*

It can. A `code_execution_tool_result` block holds code execution output, and it becomes possible whenever another tool in the request lists code execution in its `allowed_callers`. Web search versions `web_search_20260209` and later do that by default, which includes your `web_search_20260318`.

The missing field is expected too. When the block contains an `encrypted_code_execution_result`, that result has `encrypted_stdout` instead of `stdout`. Update your response handling to recognize the `code_execution_tool_result` type, and stop assuming that every result inside it has a `stdout` field.